PostVisit AI is the subject of a Code with Claude session listed on claude.com, which is about how a practicing cardiologist built a working patient follow-up platform in 7 days. According to the session description, the cardiologist built clinical workflow tools for two stages of care: pre-visit and post-visit. Claude had two roles in the project. It served as the cardiologist's coding partner, and it was also the AI embedded in the tools themselves.